Should a client trim its message history once older turns have been summarized? On the Claude Messages API, trimming is optional. Sending the full list works because the API disregards content that precedes the summary, and starting the list at the summary works too. The exception involves async tools, where a call may be unfinished at the point of the summary and retaining the original messages is the only always-safe approach. The boundary in both cases is the `compaction` block from threshold compaction (`compact_20260112`, beta header `compact-2026-01-12`).